**What should the Keycloak client for a self-hosted Claude Managed Agents deployment look like?**

*I was going to use the deployment's issuer URL as the client ID, since it's unique. What else does the client need?*

Pick a different ID: the client ID must not be the deployment's issuer URL. For a realm that accepts workload authorization grants signed by a self-hosted Claude Managed Agents deployment, create the deployment's client with **Client authentication** on and **JWT Authorization Grant** as its only flow. Allow the identity provider that you added for the deployment.

Two tabs cover how the client authenticates. On **Credentials**, select **Signed JWT**. On **Keys**, import the deployment's key set as a **JSON Web Key Set**. The **Client scopes** and **Advanced** tabs also need changes before the client is complete.